**How to prepare the pairing of a Slack workspace with Claude Tag**

Pairing links a Slack workspace to the Claude organization that will run Claude Tag, which is Claude working in Slack channels. Order the preparation by lead time.

**Step 1: File network requests first.** List the services you plan to connect. Each one has to be reachable from the internet. For any service that restricts traffic by source IP, add Anthropic's published egress range to its allowlist. Enterprise allowlist changes can take days, so start this well before pairing day.

**Step 2: Choose one Claude organization.** A Slack workspace, or an Enterprise Grid, is paired with a single Claude organization at a time. If your company has several, settle which one holds the pairing before you connect anything.

**Step 3: Find an Owner of that organization.** Only an Owner or Primary Owner can pair, and the role must be held in the organization you chose in step 2. Being an Owner of a different Claude organization does not count.

**Step 4: Find a Slack workspace admin.** This person installs the app and generates the pairing code. On Enterprise Grid, a Grid org admin also qualifies. One person can fill both this role and the Owner role.

**Step 5: Schedule a shared time.** The pairing code works once and expires 15 minutes after it is generated. If the Slack admin and the Owner are different people, have both online together, and generate the code only when the Owner is ready to pair.